Engineers at a robotics startup report that quick questions in the desktop app work fine, while long answers die partway with a `504`. Yuki, who manages the network, already lengthened the timeout on the main proxy and is puzzled that the error persists. A load balancer in front of it still has a shorter limit.

For Claude Desktop on 3P (third-party), the response timeout must be set on every proxy and load balancer on the route, not only on the LLM gateway that receives the sessions' requests. Each timeout has to be longer than the slowest complete response. If a proxy's response timeout is shorter than the response takes, that proxy ends the request with its own error, such as `504`. Yuki finds how long the slowest complete response runs, lists each proxy and load balancer on the route, and sets all their response timeouts above that figure.